The `betaZodTool` helper builds Zod-typed tools for the beta tool runner in Claude's TypeScript SDK, `@anthropic-ai/sdk`. Its options are `name`, `description`, `inputSchema` (a `z.object({...})` whose fields may carry `.describe(...)`) and an async `run` function that receives the input. From SDK 0.136.0 the options also accept `eager_input_streaming: true`, which streams the tool's input as it is generated.

```typescript
import { betaZodTool } from "@anthropic-ai/sdk/helpers/beta/zod";
import { z } from "zod";

const getStock = betaZodTool({
  name: "get_stock",
  description: "Get the stock level for a product",
  inputSchema: z.object({ sku: z.string().describe("Product SKU") }),
  run: async ({ sku }) => `12 units of ${sku}`,
  eager_input_streaming: true,
});
```